**Which procedure to follow when upgrading the Zoom Probe SDK**

A developer moving the Zoom Probe SDK to a newer release is told to follow the standard SDK upgrade workflow, documented in `general/references/sdk-upgrade-workflow.md`. That direction comes from the partner-built Zoom plugin for Claude, found in the anthropics/knowledge-work-plugins repository on GitHub. The file that gives it is the plugin's Probe SDK versioning and compatibility reference, located at `partner-built/zoom-plugin/skills/probe-sdk/references/versioning-and-compatibility.md`.